**How long does it take to generate an Excel, PowerPoint or PDF file with Claude's Skills feature?**

The Skills Cookbook in anthropics/claude-cookbooks recorded the times it observed in its guide, `skills/CLAUDE.md`. Excel took about 2 minutes. PowerPoint took about 1-2 minutes for simple presentations of 2-3 slides, and PDF also took about 1-2 minutes. The guide added that generation times were consistent at 1-2 minutes for well-scoped examples.

These are the cookbook's own observations from generating documents with Skills, the packages of instructions, code and resources that give Claude specialized capabilities. The guide notes that file creation takes longer than a typical API call.